An outside AWS consultant wrote the key policy for a museum's audio-guide script generator, using an organization ID someone read out over a call. The museum's admin isn't sure it was copied correctly.

The dialog for adding a customer-managed encryption key (CMEK) offers a direct comparison, on Claude Platform and on Claude Enterprise alike. It displays the **Organization ID for the key policy**. Before pasting the ARN into **KMS key ARN**, the admin checks that the AWS KMS key policy contains that ID, which belongs in this condition:

```json
"Condition": {
  "StringEquals": {
    "kms:EncryptionContext:anthropic:org_uuid": ["<ORGANIZATION_UUID>"]
  }
}
```

The value is the Anthropic organization UUID without the `org_` prefix. The condition has to stay in the policy, or verification fails. Once the IDs match, the admin pastes the ARN and clicks **Add**.